"Rival firms keep showing up ahead of us, and I can't tell why," says the marketing lead at a regional accounting practice. He suspects several causes: search terms the firm has overlooked, weak incoming links, and chatbots that name other firms more often than his.

Each suspicion matches a use given in the Claude marketplace listing for the Ahrefs plugin. The listing says the plugin can be used to discover keyword opportunities, compare competitor performance, audit link profiles and measure share of voice in LLM responses. A link profile is the set of links pointing to a site. An LLM is a large language model, and share of voice is a brand's portion of the attention relative to others.

He adds the plugin through "Add to Claude" on its listing page and can then put those four jobs to Claude.